An employee joining a company that uses Claude can be set up on the first day. By the end of it they should have three connectors authenticated so Claude can reach their tools, their department's plugin installed, and one run of its flagship skill completed. Installing the Claude desktop app is conditional: it applies when the job involves files and applications on the person's computer, or when the organization makes it a requirement. Anthropic suggests adding these steps to new-hire onboarding as part of the Day-1 checklist.